`hasattr(client.beta, "deployments")` tells Python code whether the installed SDK exposes Claude Managed Agents deployments (beta), which are newer than the rest of the product.

```python
supported = hasattr(client.beta, "deployments")
```

The CLI equivalent is `ant beta:deployments --help`. With support confirmed and the agent and environment IDs in hand, `deployments.create()` takes `schedule`, `initial_events` and `async_tools` to set up the scheduled agent. Without support, the fallback is raw HTTP to `POST /v1/deployments` with the `managed-agents-2026-04-01` beta header.